A sales operations analyst at an insurance brokerage spends planning season moving between slides, spreadsheets, documents, and email. He needs a quota model that finance can inspect and charts that the reps can still adjust.

Claude for Microsoft 365 is the product that Anthropic presents for sellers working this way. It produces proposal decks in the team's template with editable charts, quota and comp models with real formulas, and RFP (request for proposal) responses with tracked changes. All of this happens without leaving Microsoft Office 365.

Real formulas give finance calculations to examine, and editable charts let reps make their own changes. Anthropic also says context carries across the apps and the user's Outlook threads, so background from his email follows him into the model and the deck.